**I'm a Workspace Admin, so I should be able to create a service account key or an org-wide Claude API key, right?**

Not on the strength of that role. On Claude Platform, your organization role determines whether you can create these three kinds of key:

- service account keys
- keys for the default workspace, which every organization has
- keys scoped to the organization rather than to one workspace

Workspace Admin is a role inside a single workspace. For key creation, it covers personal keys and legacy workspace keys in that workspace, with the Claude Code workspace as an exception. If you need one of the three kinds listed above, look at the role you hold in the organization.